# Briefing: What the Edit-Protection Check Does and Does Not Prove

**Subject:** Check 7 of `modernize-preflight` in the code-modernization plugin for Claude Code.

**Purpose.** The plugin's commands are all written never to edit `legacy/$system`, the folder holding the legacy code. That remains a convention until something enforces it, so Check 7 looks for a deny rule that does.

**Method.** The check is read-only: it tells Claude never to edit a settings file and never to suggest loosening a permission. It reads whichever of these exist: the project's `.claude/settings.json` and `.claude/settings.local.json`, and the user settings at `~/.claude/settings.json` or `settings.json` in `CLAUDE_CONFIG_DIR`. Managed organization settings are outside its view, so a rule set there would not appear.

**Outcomes.** Only ✅ and ⚠️ are possible; ❌ is never used, and no command's verdict depends on the result. A ⚠️ means no deny rule was found or a symlink's target is uncovered. In that case the check prints a snippet for the project's `.claude/settings.json`, with `Edit(//<real path of the target>/**)` added for a symlink:

```json
{ "permissions": { "deny": ["Edit(/legacy/**)"] } }
```

A ✅ names the file and rules, and if one rule is a bare `Edit`, it notes that `analysis/` and `modernized/`, where commands write, are blocked too. Nothing beyond the file and rule is quoted, as user settings can hold credentials.

**Limit.** Whatever the status, the command warns that a green row is no guarantee. A permission rule covers Claude's file tools and the shell commands it recognizes (`sed`, `tee`, `> file`), but a script that opens the files itself falls outside it. The hard guarantee comes from the operating system: a read-only mount, or a sandbox that blocks shell writes.